**Which event does a Claude Code mod handle to approve or block a tool call before the permission prompt shows up?**

Handle `tool.check`. A mod's hooks are event handlers, functions that Claude Code runs when a named event happens, and `tool.check` is the event where Claude Code decides whether a tool call may run. A hook registered on it can approve or refuse the call before the user is asked anything.

```javascript
on('tool.check', { tool: 'Bash' }, async ($, e, next) => {
  const decided = await next(e) // Claude Code's own decision
  return decided                // or return your own decision object
})
```

The three arguments are the mods API (`$`), the event (`e`), and the next handler in the chain (`next`). The object after the event name is a matcher, which here limits the hook to Bash calls.